A wedding photographer has two leads on her mind. One has been silent for nine days, and another is still open although its expected close date passed last week. She wants both called out before they fade.

The business-pulse skill in Anthropic's Small Business plugin has a rule for each. A stale deal is one with no activity in 7 or more days, and it gets flagged. A slipped deal is an open deal whose close date is in the past, and it is always flagged.

Her nine-day-quiet lead is stale under the default, and her overdue lead has slipped. The stale cutoff is adjustable: the thresholds file carries the note `# TODO: owner may prefer 14 days`. With 14 days set, the nine-day lead would not yet be stale, while the slipped deal would still be flagged.